The `audit-support` skill in Anthropic's finance plugin includes a table of relevant assertions by account type, used in SOX 404 scoping, the step that identifies significant accounts and the assertions relevant to them. For revenue, the table gives four key assertions: occurrence, completeness, accuracy and cut-off. For accounts receivable it gives three: existence, valuation (with the allowance noted in parentheses) and rights.